Can a request use tools and also dictate how Claude's reply begins? On January 15, 2025, the Claude API started permitting that combination. Developers working with tool use could, as of that release, provide the first part of the response themselves. The technique of providing that starting text is known as prefilling the response, or prefill.